Fourteen tools make up the tool list of a translation plugin in the Claude marketplace. Seven names begin with "get": `get-custom-instruction`, `get-document-status`, `get-glossary-dictionary-entries`, `get-glossary-info`, `get-source-languages`, `get-style-rule`, and `get-target-languages`. Two begin with "list": `list-glossaries` and `list-style-rules`. The other five are `correct-text`, `download-document`, `rephrase-text`, `translate-text`, and `upload-document`. All 14 belong to the DeepL plugin for Claude.